Status code and `error.type` are the normal basis for handling Compliance API errors, but a few different failures share both. For example, "API not enabled" and "key not restricted to the organization" are each a 400 with type `invalid_request_error`. To tell such cases apart, look first for an error code, and fall back to the message only if the response has none. The code, when present, is found in `error.details.error_code`.